**Case study: an agent that reads public bug reports**

A small team is designing an agent on Claude Managed Agents (beta) to read bug reports filed by the public, label them and close duplicates in the team's tracker. The first draft leaves every tool enabled and puts the tool that closes reports on `always_allow`.

The reports are untrusted input, because anyone can write one. That calls for a look at which tools and credentials the agent holds while it reads them. The rule is firm: an agent reading untrusted input must not have `always_allow` on any tool that writes files, runs commands or changes records. Closing a report changes a record, so the draft breaks the rule.

The revision makes three changes.

- **Fewer tools.** The team sets `default_config.enabled` on the agent toolset to `false` and switches on only the tools this job needs. Java and PHP spell the setting `defaultConfig.enabled`, and C# and Go spell it `DefaultConfig.Enabled`.
- **A policy per tool.** The `permission_policy` setting (`permissionPolicy` in Java and PHP, `PermissionPolicy` in C# and Go) is `auto` for most tools. Two conditions call for `always_ask`: the tool's effects outside the sandbox are ones you cannot reverse, or text relayed from an end user should not by itself make the tool run. The team decides that a reporter's words alone should never close a report, so that tool gets `always_ask`.
- **Visibility.** Webhook alerts fire when a session goes idle, reaches its budget or terminates, and someone checks why an idle session went idle.

The team also adopts an optional measure: a review job of its own that runs offline on a schedule and reads the events of every session that went idle or terminated.